**Which everyday command-line tools can my agent count on in a Managed Agents cloud sandbox? I'm mostly wondering about jq, ripgrep and Docker.**

`jq` and `ripgrep` (invoked as `rg`) are both there. `docker` comes with a caveat: its availability is limited, so be cautious about depending on it.

The pre-installed tools in Claude Managed Agents (beta) `cloud` environments include:

- **Version control and HTTP:** `git`, `curl`, `wget`
- **JSON and YAML:** `jq`, `yq`
- **Archives:** `tar`, `zip`, `unzip`
- **Terminal multiplexer:** `tmux`
- **Builds:** `make`, `cmake`
- **Text processing:** `sed`, `awk`, `grep`, `diff`, `patch`
- **Editors:** `vim`, `nano`

Self-hosted sandboxes aren't covered by this list, since their tools come from your own worker.